**`ncr.md` and `supplier-caused-flag.md`**

`ncr.md` is the handoff contract in the Claude for Manufacturing plugin that passes from the `ncr-writeup` skill to the `root-cause-capa` skill, and it is used in chains 2 and 5. `supplier-caused-flag.md` passes from `root-cause-capa` to `supplier-quote-request` and is used in chain 5. A handoff contract is a file in `shared/contracts/` that defines the shape one skill emits and another consumes, and chains are the plugin's numbered sequences of skills.